`dig` shows what an MCP server's hostname resolves to, which is the thing to check when the proxy of an MCP tunnel in Claude Enterprise logs `IP validation failed`. Run it on the proxy's host or, on Helm, from a pod in the cluster, using your server's hostname in place of the example:

```bash
dig +short docs-mcp.example.corp
```

Leave IP validation on, and allow another address range only if the returned address is legitimate.